For a cited answer drawn from live web sources, the Oxylabs Web API plugin for Claude includes a component that runs a search through the Oxylabs Web API and then reads the pages. That search ranks results for the target country, while the reading step takes in whole pages as clean Markdown. The component's name is `oxylabs-web-research`.